**Q: I assumed checkpointing covers everything my agent does, including work it hands off to subagents. After a rewind, though, some subagent edits survived. What did I get wrong?**

File checkpointing in the Claude Agent SDK, the feature that lets you restore files to an earlier state with `rewindFiles()` (TypeScript) or `rewind_files()` (Python), doesn't track edits that a subagent applies. The exception is a skill with `context: fork` running in the foreground, whose edits are tracked.

For other subagent edits, the result depends on the file. If the main conversation had already edited that file, the rewind reverts the subagent's changes in it. If the main conversation hadn't edited it, the subagent's changes stay on disk. Use git to revert those remaining files.